Closing the app doesn't have to stop a task that is in progress. With Claude Duet (research preview), the work happens on a cloud computer that belongs to the agent, so it can continue while the person steps away. To learn when a result is finished or waiting for review, the person should enable notifications during setup; with them on, Claude Duet's messages also show up on the phone.